**Q: Why did Harvey end up adding Claude to its legal platform?**

Anthropic's case study on Harvey gives two reasons. The first was performance: in Harvey's evaluation, Claude delivered statistically significant improvements on complex workflows requiring long-context reasoning, which means reasoning over large amounts of text such as extensive legal documents. The second was Harvey's commitment to offering its customers choice. Together, these made Claude what the case study calls "an ideal addition" to the platform. The finding came from Harvey's own testing when the legal AI company evaluated models for its platform expansion. The case study does not state the size of the improvements or the Claude model version involved.